An end customer's Claude API requests work fine for a few minutes after a cleanup job and then begin returning `400`. One explanation is that they still carry an ID that the job removed. There's a lag of up to about 10 minutes in which such inference requests may go through, and afterward the platforms that check the ID on every request refuse them. The fix applies on every platform: take the deleted user profile's ID out of your requests.